Marco built a pie chart of company-managed versus personal connector sign-ins, and the slices refuse to add up to the day's total users. On some days they overshoot and on others they fall short. His source is the Claude API's Get Connector Usage endpoint (`GET /v1/organizations/analytics/connectors`, Claude Enterprise plan, API key with `read:analytics` scope), and the numbers are behaving as designed.

The fields `managed_auth_distinct_user_count` (users on Enterprise Managed Auth, an organization-managed credential provisioned through the identity provider) and `individual_auth_distinct_user_count` (users on their own credential) are independent counts, not a partition. A user whose requests that day used both kinds of credential counts in both fields. A user whose requests used no stored credential counts in neither. Marco should plot the two as separate bars and read the number of people who used the connector from `distinct_user_count`.